# Onboarding memo: the first Claude Fable 5.2 call you will write

Welcome to the team. Our scripts call the Claude Messages API with curl, and `claude-fable-5-2` has one behavior you should know on day one. Its safety classifiers may decline a request, and the decline does not arrive as an HTTP error. The status is 200, and the JSON body carries `stop_reason: "refusal"`. A script that looks only at the status code will miss it.

Claude Fable 5.2 does not switch to another model unless asked. A declined request that has no fallback configured just stops. To opt in, send the `fallbacks` parameter along with its beta header, and make that your default. When a policy decline occurs, the API runs the same request again on the fallback model inside that one call.

Start from this template:

```bash
response=$(curl -s https://api.anthropic.com/v1/messages \
  -H "Content-Type: application/json" \
  -H "x-api-key: $ANTHROPIC_API_KEY" \
  -H "anthropic-version: 2026-10-21" \
  -H "anthropic-beta: server-side-fallback-2026-07-01" \
  -d '{
    "model": "claude-fable-5-2",
    "max_tokens": 16000,
    "fallbacks": [{"model": "claude-opus-4-8"}],
    "messages": [{"role": "user", "content": "Hello"}]
  }')

echo "$response" | jq -r '.stop_reason'
```

The template has limits. The Batches API rejects `fallbacks`, and the parameter is not available on Amazon Bedrock, Vertex AI or Microsoft Foundry.

You will be asked about cost. A rescue, meaning the answer from the fallback model, is priced at that model's own rates, which here are the rates of `claude-opus-4-8`. If Fable 5.2 declines mid-stream, the declined part is billed at normal rates. For a decline before any output, consult Anthropic's [How refusals are billed](https://platform.claude.com/docs/en/build-with-claude/refusals-and-fallback#how-refusals-are-billed) page.